**Which organizations can read their allowlist by API**

Whether an organization can fetch its IP allowlist through the Claude API depends on what type of organization it is. If it is managed through a cloud provider, the feature is unavailable. If it is a Claude Enterprise or a Claude Console organization, the feature is available, provided the organization is enabled for the beta and sends `anthropic-beta: admin-ip-allowlist-2026-10-22` with each request. The feature is the IP Allowlist API, currently in beta, and its read endpoint is `GET /v1/organizations/ip_allowlist`.